# Decision Guide: Choosing DCF Inputs with the Initiating-Coverage Reference

Several inputs to a discounted cash flow (DCF) model involve a choice. This guide collects the options given by the valuation reference of the initiating-coverage skill, in the equity-research plugin of Anthropic's financial-services repository.

**Which revenue approach?** For the 5-10 year projection, top-down starts from market size (TAM) and applies market share. Bottom-up multiplies units sold by price per unit. A hybrid combines multiple drivers. Considerations include management guidance, historical growth, industry growth rates, market trends, competitive dynamics, market share evolution, product pipeline, new market opportunities and macroeconomic factors.

**Is the business cyclical?** If so, the reference calls the exit multiple method more appropriate for terminal value. It multiplies final-year EBITDA by an exit multiple based on current trading comps.

**Which beta?** Cost of equity follows CAPM, Risk-Free Rate + Beta × Equity Risk Premium. Either regress the stock's returns against the market or use a comparable beta. The 10-year Treasury yield supplies the risk-free rate, and the premium has a historical average of roughly 5-6%.

**Does the company have bonds outstanding?** Cost of debt is the risk-free rate plus a credit spread. Use the current borrowing rate or the rate implied from bonds. With no bonds outstanding, adjust for credit rating.

**Current or target capital structure?** The weighted average cost of capital weights each source by market value over total value, E/V for equity and D/V for debt:

```
WACC = (E/V × Cost of Equity) + (D/V × Cost of Debt × (1 - Tax Rate))
```

Choose the target structure when it differs significantly from the current one.